**Calculating `total_input_tokens`**

`total_input_tokens` for a Claude API request with prompt caching is the sum of three usage fields: cache reads, cache writes and the tokens after the last cache breakpoint.

```text
total_input_tokens = cache_read_input_tokens + cache_creation_input_tokens + input_tokens
```

Consider a request that reads 100,000 tokens from the cache, writes 0 new tokens and carries a 50-token user message after the breakpoint. Its `input_tokens` value is 50, yet the total processed is 100,050 tokens.